**Q: All I have is token usage from my baseline at its usual effort. Usable for projecting a new Claude tier's low-effort cost?**

Only after an adjustment. The cost-plausibility screen in a Claude model × effort search, which decides whether a tier stays in the grid, requires effort-matched projections. A token profile recorded at a different effort overstates a low-effort cell by roughly the effort ratio. At the screen, that error makes a tier look too expensive, so it gets excluded silently.

The preferred input is a low-effort profile from the old model. If the baseline's own-effort profile is the only one you have, discount it by the effort ratio measured in the round-0 diagnostic (the old-model runs at another effort), and then apply the bar.